A volunteer who maintains a freely shared networking library in her spare evenings had a long list of security work and no budget for it. She wondered whether any AI company was putting money toward making publicly shared code like hers safer.

Anthropic made a statement on this on August 21, 2026. In the announcement that brought its Claude Mythos 5 model to Claude Security, the company said it was launching a $35M fund to help secure open-source software. The amount is 35 million dollars, and the stated purpose is the security of open-source code.

The fund was a separate item from the product news around it. Claude Mythos 5 in Claude Security was offered in public beta to security teams on Claude Enterprise plans, while the fund was directed at open-source software.